The SingleStore plugin is the official SingleStore plugin for Claude Code. SingleStore made it, and it is listed in the Claude plugin marketplace. Its listing names four things that it provides: a hosted MCP connection, schema exploration, read-only Starter queries, and local Docker helpers. These come packaged as one connector, three skills and four slash commands.